An office coordinator at an architecture firm keeps a running list of what has changed in the software her colleagues use. Someone mentioned over lunch that Claude now has a shared board for group brainstorming, and she wants to record when it arrived and whether it is a finished release.

The feature is Claude Whiteboards. Anthropic's Claude changelog announced it in an entry dated November 10, 2026, under the headline "Claude Whiteboards is now available in beta." The entry carries a Beta label, so her list should note that status next to the date.

For a one-line description, she can quote the changelog's summary: "Brainstorm with your team and Claude on one shared board, then turn it into a doc or a deck, or take it into another tool."